`/pdf-viewer:sign`, the command in Anthropic's PDF Viewer plugin that places a signature or initials image on a page, has a suggested companion. Its tips recommend pairing it with `/pdf-viewer:fill-form` for complete form workflows. That second command belongs to the same plugin and fills PDF form fields interactively, with guided field-by-field completion and a live preview.